A video game studio has Claude produce a huge lore compendium, and nobody can predict how many calls it will take. The tools programmer needs a rule for when to call again and what to put in each call.

Resumable Messages (Claude API beta, header `resumption-2026-10-08`) supplies the rule: loop while `stop_details.resumption` has the type `available`, which means the turn paused with a resumption token. Each pass has three steps:

1. Add the response's complete blocks, its `content`, to one `assistant` message at the end of `messages`.
2. Set `resumption.token` to the token of that same response.
3. Send the request again, changing only the fields that are allowed to change.

A resuming request can pause too, which is why this is a loop. It stops when `stop_details` has no `available` token. Since a turn can pause many times and every request is billed, the programmer also sets a limit of their own.